**Q: Let me check my understanding. If we use Claude Managed Agents with a self-hosted sandbox plus MCP tunnels, do the place where tools run and the services the agent talks to both sit under our own controls?**

Yes, that matches how Anthropic described the two features on May 19, 2026. The sandbox where a Claude Managed Agent executes tools and the services it reaches both run within the established boundaries of your enterprise, under your security and runtime controls. The self-hosted sandbox (public beta at announcement) covers tool execution. MCP tunnels (research preview) cover the connection to your private Model Context Protocol servers. The agent loop, which handles orchestration, context management and error recovery, remains on Anthropic's infrastructure.